# How to list and fetch prompts from an MCP server

These steps are for a Model Context Protocol (MCP) client that follows specification version 2026-07-28 and wants to use a server's prompt templates.

**1. Attach `_meta` to each request.** Every request MUST include the required `_meta` fields. This request metadata consists of `io.modelcontextprotocol/protocolVersion`, `io.modelcontextprotocol/clientInfo` and `io.modelcontextprotocol/clientCapabilities`. The samples below leave `_meta` out to stay short, so they are incomplete as real requests.

**2. Ask for the list.** Send the JSON-RPC 2.0 method `prompts/list`. The operation supports pagination and caching, and the optional `cursor` parameter handles the paging.

```json
{
  "jsonrpc": "2.0",
  "id": 1,
  "method": "prompts/list",
  "params": { "cursor": "optional-cursor-value" }
}
```

**3. Read the result.** The specification's sample result holds `"resultType": "complete"`, the `prompts` array, a `nextCursor` for the following page, and two caching fields, `"ttlMs": 600000` and `"cacheScope": "public"`.

**4. Request one prompt.** Send `prompts/get` with the prompt's `name` and an `arguments` object. The MCP completion API can auto-complete argument values.

```json
{
  "jsonrpc": "2.0",
  "id": 2,
  "method": "prompts/get",
  "params": {
    "name": "code_review",
    "arguments": { "code": "def hello():\n    print('world')" }
  }
}
```

**5. Use the messages.** In the specification's sample, the resolved prompt comes back with `"resultType": "complete"`, a `description`, and a `messages` array. Each message pairs a `role` with a `content` object:

```json
{
  "role": "user",
  "content": {
    "type": "text",
    "text": "Please review this Python code:\ndef hello():\n    print('world')"
  }
}
```